**Q: What happens to the agent's work when a Claude Managed Agents session runs out of budget? Do I lose everything?**

Nothing is thrown away. A budget is the optional spend cap set when a session is created. On reaching it, the session goes `idle` with `stop_reason: budget_reached`, and both history and sandbox are kept.

To resume, raise the budget or remove it by setting it to `null`. Removal is one-way. In a multiagent session, all threads share a single cap. Deployments copy their own budget onto each run.